Jittered exponential backoff, between 5 and 120 seconds, spaces out the retries of a Claude Managed Agents (beta) webhook. Anthropic makes at most three delivery attempts for each endpoint and event, and a response that triggers auto-disable of the endpoint gets no retry at all. Once the final attempt fails, the event is dropped. It isn't queued for later, and nothing signals the loss. Webhooks are not a durable log, so seeing every transition requires reconciling through the API by listing or fetching the resource.